**Q: New here. On Claude Platform on AWS, would an `org:admin` OAuth token get me into the organization-management endpoints? I read that it covers more than an admin key does.**

That comparison holds for Claude Console organizations, where the `org:admin` token reaches OAuth-only endpoints that reject API keys. Claude Platform on AWS accepts neither credential: Admin API keys (`sk-ant-admin...`) and OAuth tokens both don't work there.

Admin API requests on that platform travel through Amazon's gateway, and you sign them with your own AWS credentials. For usage and cost analytics (beta), the IAM actions `ListAccountUsage` and `ListAccountCost` authorize the calls. Even with correct signing, only the workspace, CMEK (customer-managed encryption key) external-key, telemetry destination, and usage and cost analytics endpoints work on AWS.